**Which clouds offer fast mode for Claude Fable 5.2? We're split between Microsoft Foundry and AWS.**

Foundry was on the launch list, and the AWS platforms weren't. Anthropic launched fast mode for Claude Fable 5.2 and Claude Mythos 5.2 on November 9, 2026, offering up to 2.5x faster output at premium pricing. It was available in Messages API requests on:

- the Claude API
- Claude Models on Google Cloud (Anthropic managed)
- Claude Models on Google Cloud (Google managed)
- Microsoft Foundry, as a separate deployment

On Foundry, plan for that separate deployment. Amazon Bedrock and Claude Platform on AWS carried Claude Fable 5.2 itself at launch, but neither was named for fast mode. Treat 2.5x as the upper bound, since the figure was given as "up to."